Keeping prompts and completions for at least 30 days rules out retaining nothing. Anthropic's standard policy for Covered Models, its models designated for extra safeguards, therefore excludes zero data retention from any workspace, Claude Enterprise organization, or third-party platform such as an Azure Subscription that has access to them. Prior Claude models remain usable by eligible customers on their existing settings and agreements. Separately, a limited-time arrangement, which Anthropic may modify or withdraw, gives eligible customers the option of zero data retention with Claude Fable 5, Fable 5.1, and Fable 5.2 for internal business applications.